**Q: What sort of stuff is actually in Anthropic's claude-code-playground repo?**

The anthropics/claude-code-playground repository gathers four kinds of content from the Anthropic DevRel team:

1. The team's actual Claude Code setups: real hooks, `CLAUDE.md` files, `settings.json` examples and end-to-end personal workflows, with commentary on why they are set up that way.
2. Demos of what is possible.
3. Reusable skills that the team itself uses and that are not part of the official plugin marketplace.
4. Launch demos, meaning demos that were shown at model launches.

All of it is shared as-is, without support, and the repository is not an official Anthropic product.